"Automate the grading" and "favor volume over polish" are two of the rules for designing eval cases in Claude Academy's Introduction to Evals course. The first exists because you will run the set again and again, so everyday grading has to work without a person. The second says that, for the same effort, many cases graded automatically tell you more than a few graded carefully by hand. A case is an input paired with its expected answer.